**Using the `ant` CLI with a federation rule that applies to all workspaces. History says `workspace_id_required`. Fix?**

Set `workspace_id` in a federation profile, then set `ANTHROPIC_PROFILE` to that profile's name. That is the route for the `ant` CLI.

The failure happens in Workload Identity Federation whenever the rule is enabled for all workspaces, or for more than one, and the token exchange omits `workspace_id`. The endpoint returns `401 authentication_error`, and the Claude Console authentication history shows the reason you saw.

Outside the CLI, set the `ANTHROPIC_WORKSPACE_ID` environment variable, or send the `workspace_id` body field on a raw `POST /v1/oauth/token` request. In every case the value is the `wrkspc_...` ID of the workspace you want the minted token scoped to.